**We show a "verified" badge beside a user's email. How do I keep it accurate when Claude sign-in tokens are refreshed?**

Carry the status forward from the last sign-in. With signing in with Claude (beta), a refresh whose scopes include `email` returns the account's current address but never `email_verified`, and that absence tells you nothing either way. At every sign-in, save the address and whether the ID token included `email_verified`. After a refresh, compare addresses, as in this Python function:

```python
def badge_after_refresh(saved_email, saved_had_email_verified, refreshed_claims):
    if refreshed_claims["email"] == saved_email:
        return saved_had_email_verified
    return False
```

A matching address keeps the status it had at sign-in. A different address counts as unverified, so the badge comes off.